**Before I remove a project that has recurring jobs set up, will the delete stop all of them, and if not, who can?**

Not necessarily all of them. For a project in the new projects experience, the Compliance API's Delete project call ends some of the project's scheduled tasks, while others can keep running once the project is gone. The person who can remove a leftover task is the user who owns it, by deleting it in claude.ai. Classic projects behave differently: Delete project does not delete their Cowork scheduled tasks, and no Compliance API endpoint does, so the owner handles those in claude.ai as well. These endpoints are limited to Claude Enterprise organizations.